A pub-quiz question generator summed one cost column per bar and found zeros beside its busiest customers. Those bars pay for Claude themselves through Linked billing, part of the Claude Platform OAuth Beta Service, where requests bill the customer's own Claude organization.

The developer was reading `amount`, one of two fields on the cost endpoint of the Usage and Cost Analytics API that behave differently:

| Who pays | `amount` | `list_amount` |
| --- | --- | --- |
| Your organization | The request's cost | The request's list price |
| Your customer | 0 | The request's list price |

`amount` uses the same measure as **Your spend** in the Claude Console, so it answers what the vendor itself spent. `list_amount` holds the list price no matter who paid, which makes it the column for comparing self-paying bars with the ones that the vendor covers.